Priya runs the office for a small landscaping firm. A colleague told her that the automation service the company already pays for can be reached from inside Claude, and she wants to know where to find it and how to switch it on.

What she is looking for is Make, a plugin listed in the Claude marketplace on claude.com. Its page carries the tagline "Build Make automations and AI Agents from Claude", which sums up what it is for: creating Make's automations and agents while working in Claude. To install it, Priya opens the Make listing at claude.com/marketplace/plugins/make-connector and clicks the button labelled "Add to Claude", which opens in a new tab.